Calling Claude Opus 4.6 or Claude Sonnet 4.6 through Amazon Bedrock's `bedrock-runtime` endpoint with `thinking-display-titles-2026-12-01` might produce a 400 error, a risk shared by Claude 4.6 and earlier models on that endpoint. The remedy is to omit the header and use a different display value. The header belongs to thinking titles, streamed Messages API status lines whose beta spans Microsoft Foundry, Claude Models on Google Cloud (Google managed and Anthropic managed), Claude Platform on AWS, Amazon Bedrock, and the Claude API.